A product manager files a build request as a GitHub issue and asks how the system knows that the work is finished, given that no person reviews the run and closes the ticket. The system is riv2025-long-horizon-coding-agent-demo, an archived Anthropic repository built for AWS re:Invent 2025, in which an autonomous agent builds full-stack apps from issues.

Completion hangs on one phrase. The agent outputs "🎉 implementation complete", and `claude_code.py`, the file that runs the agent loop, detects that text as the signal. The orchestrator, `bedrock_entrypoint.py`, then handles the GitHub side in three steps: it posts to the issue, marks it complete and closes it. For the product manager, the visible result is a new post on the issue followed by its closure.